Managed settings let a Claude Code administrator restrict cross-session messaging, the exchange of text between a user's sessions, for a whole organization. The configuration combines deny rules with an inbound refusal:

```json
{
  "permissions": {
    "deny": ["SendMessage", "ListAgents"]
  },
  "crossSessionInbound": "refuse"
}
```

Claude Code continues to bind each session's inbox socket, the local endpoint where messages arrive, but it drops everything received there and delivers nothing to Claude. Because `SendMessage` also serves subagents and agent-team teammates, denying it removes that messaging too.